**Why Burkina Faso for the IRC's Claude pilot?**

Burkina Faso volunteered first. Kristy Crabtree, global lead of technology for programs at the International Rescue Committee (IRC), told Anthropic that the pilot grew out of a higher-level need to visualize the IRC's data across sub-Saharan Africa. The IRC reached out to six different countries, Burkina Faso among them. "They were actually the ones that raised their hands first," Crabtree said. The resulting pilot uses Claude to turn inconsistent frontline health data into offline dashboards.